Porting a PDF workflow between platforms can force a change in how the file is supplied to Claude. If the destination allows only encoded data in the request, a source such as `{"type": "file", "file_id": ...}`, which points at a Files API upload, has to be replaced with a source of type `base64`. Amazon Bedrock is such a destination. It supports PDFs for all Claude models through the Messages API and through Managed Agents, and in both cases only base64 sources work.